Before a quarterly meeting, a deputy general counsel named Tomás wants one view of where the document-preservation notices stand across every dispute his team is running, without opening each file.

The `/legal-hold` skill in the `litigation-legal` plugin of Anthropic's anthropics/claude-for-legal repository gives that view. A legal hold is a notice requiring people to preserve material relevant to a matter. The skill's arguments are:

```
[slug] [--issue | --refresh | --release | --status]
```

The slug identifies a single matter. Tomás leaves it out and runs:

```
/legal-hold --status
```

With `--status` and no slug, the skill reads the matter log `_log.yaml` and produces a portfolio-wide hold report. The other three flags act on one matter's hold: issuing it, refreshing it or releasing it. Had Tomás given no flag at all, the skill would prompt him instead of choosing a mode.